When many variables are checked for correlation, a correlation-matrix heatmap is the preferred chart and a pair plot the fallback. With only two variables a scatter plot is best, and a bubble chart can carry a third variable through its size. Distributions go on a histogram first, with violin plots, strip plots, or box plots for group comparison as other options. These recommendations belong to the data-visualization skill in Anthropic's Data Analyst plugin, published in anthropics/knowledge-work-plugins on GitHub.